`denials` is a count in the run summary line of the Claude Cookbook's scheduled repository reviewer (Claude Agent SDK, Python). A value above zero does not mean the run failed; it shows the read confinement working. The recipe's `PreToolUse` hook denies root-anchored Read attempts such as `/app/config.py`, and the agent retries with paths inside the repository. Whether the count is non-zero depends on which paths and patterns the agent tries first. `deny_reads_outside_repo` is the recipe's own hook function.

```python
hooks={
    "PreToolUse": [
        HookMatcher(matcher="Read|Grep|Glob", hooks=[deny_reads_outside_repo(repo)])
    ]
},
```